**Decision guide: who requests which kind of deletion on Claude Team and Enterprise plans**

Three different requests are easy to confuse on a Claude Team or Enterprise plan. Each has its own requester and its own recipient.

**You are a member without an Owner role and want your account removed.** Go to an Owner of your organization. A non-Owner member needs an Owner to have the account removed.

**You are an Owner or Primary Owner and want a former member's account and data erased.** Removing the person from the organization does not accomplish this, because removal leaves the account and its data in place. Permanent deletion is a separate request to Anthropic Support, and either role can make it. Send it from your own email address, give the former member's email address, and state in writing that the account and data should be deleted. Be certain before sending, since nothing can reverse the deletion afterward.

**You want to delete the whole organization's Team or Enterprise plan.** This also goes through Anthropic Support, but the list of eligible requesters is shorter. Only the account's Primary Owner can make an organization-level deletion request.

| Goal | Who acts | Whom they contact |
|---|---|---|
| Have my own account removed | Non-Owner member | An organization Owner |
| Permanently delete a removed user's account and data | Owner or Primary Owner | Anthropic Support |
| Delete the organization's plan | Primary Owner | Anthropic Support |

An Owner who isn't the Primary Owner can therefore request deletion of one removed user, but has to pass an organization-wide deletion to the Primary Owner.